**Showing a colleague one chat from a Claude project**

*My teammate is already in my Claude project but can't see a conversation I had there. How do I send it over, and will they see whatever I write next?*

Chats inside a project aren't shared by default on Claude Team and Enterprise plans, so you share each one yourself. Click "Share" in the upper right corner of the chat, then click "Share" in the pop-up to generate a shareable link. The link leads to a snapshot containing every message sent before you shared, along with any artifacts. Messages you send afterward remain private by default, though you can choose to update the snapshot so that it includes them.